**We're about to ship an agent on the Claude API. What should production do about "bound to a different conversation" errors?**

Log every one, and handle it in code so the user's conversation continues. This 400 error means a thinking block failed the prefix check, because content before it changed after Claude produced it. Handling it means sending the beta header `thinking-binding-controls-2026-08-01` with `thinking.block_binding.prefix_mismatch_behavior` set to `"error"` on every request, then moving the affected conversation to `"drop_block"` when the error arrives.

You can leave `prefix_mismatch_behavior` unset, but then an empty error log isn't enough evidence that all is well. Thinking that fails the check can reach Claude in that setup, so monitor your production traffic for it.